`id`, `object`, `created` and `model` are top-level response fields that the Claude API's OpenAI SDK compatibility layer fully supports. That layer lets an official OpenAI SDK send chat completion requests to Claude after the base URL, API key and model name are changed. All four fields sit at the root of the response, beside `choices[]` and `usage`. Not every root field gets the same treatment: `service_tier` and `system_fingerprint`, for instance, are always empty.